A science teacher keeps her department's lesson plans in a shared OneNote notebook and wants Claude to turn one unit into a quiz. Signed in with her school account, she sees the notebook in the results, then gets the error "mime type 'application/msonenote' is not allowed." Claude's Microsoft 365 connector doesn't currently support OneNote. With a work or school account, notebooks show up in SharePoint search results because they are ordinary files in the libraries, but every read attempt returns that error. The way around it is to export: she saves the pages or sections she needs to Word or PDF in the same library. Both formats are ones that Claude can open from SharePoint and OneDrive, so she can then ask for the quiz from the exported file.